The founder of a small startup wants an agent to triage bug reports overnight, but he worries about waking up to a run that kept looping and a large bill. His first idea was a timer that kills the process.

The Claude Agent SDK offers two caps instead. `maxTurns` in TypeScript (`max_turns` in Python) limits the number of turns, and `maxBudgetUsd` (`max_budget_usd`) limits spend. Both are off when unset, so he must set them himself. When a turn reaches a cap, the run ends with a result message whose subtype names the cause: `error_max_turns` for the turn cap and `error_max_budget_usd` for the spend cap. His code can log that subtype to show which limit stopped the run. With a single-shot `query()`, the SDK raises after yielding that result, so the loop belongs in a try block.